Current Allocation, in the drift-analysis template of the portfolio-rebalance-review skill (Anthropic's Claude for Financial Advisors plugin), is a table with three columns: Asset Class, Value and % of Household, ending in a Total row of 100%. Beneath it sits a Fund health line that lists the analytics platform's flags for each holding, as the platform returned them. Each flag is marked †, with the note "flagged by [platform]; not a recommendation". The Fund health line is omitted when the analytics pass did not run or returned no flags.